After installing one of Anthropic's legal plugins, a law firm's IT administrator can't find the link to a tool that a colleague's plugin has. He suspects a broken install, but the cause may be simpler: many Claude for Legal connectors ship by default with only one plugin.

A connector is an MCP server linking Claude to an outside system. CONNECTORS.md in the anthropics/claude-for-legal repository lists these single-plugin defaults, among others:

- **corporate-legal**: Box
- **commercial-legal**: Ironclad, DocuSign / DocuSign CLM
- **litigation-legal**: Everlaw, Trellis, Aurora
- **legal-builder-hub**: Lawve AI
- **product-legal**: Linear, Atlassian (Jira), Asana

Someone running commercial-legal, for example, won't see Everlaw among the defaults, because it ships with litigation-legal. The administrator can confirm what belongs in an install by reading the `.mcp.json` file in that plugin's directory, the authoritative list of its default connectors.